Undoing the file edits that followed a mid-turn message in Claude Code means undoing Claude's edits from the whole turn, the earlier ones as well as the later ones. The restore has to start from the prompt that began the turn: pick it in the `/rewind` menu, then choose **Restore code**, or **Restore code and conversation** to roll back the conversation too. This route is needed when the mid-turn message has no checkpoint, which the menu shows by marking it **No code restore**.